**List Skill Versions with curl on the Claude API**

List Skill Versions, a beta endpoint, is called on the Claude API at the host `api.anthropic.com`. The curl command below puts the skill's identifier in the path through `$SKILL_ID`, sets `anthropic-version` to `2026-10-21`, and sends the API key as a bearer token in the `Authorization` header.

```bash
curl https://api.anthropic.com/v1/skills/$SKILL_ID/versions \
    -H 'anthropic-version: 2026-10-21' \
    -H "Authorization: Bearer $ANTHROPIC_API_KEY"
```